Claude Fable 5.1's break-even between the two prompt cache durations, 5 minutes and 1 hour, was 3.1% of turns paused in Anthropic's August 2026 measurement on a 20-issue triage job. The measured schedules fall on either side of it. With no pauses the 5-minute cache was cheaper ($2.42 against $3.09 USD per session), and with 10% of turns paused for 6 minutes the 1-hour cache was cheaper ($2.96 against $4.50 USD).